**Choosing a multiagent type for a Claude managed agent**

Orchestration across several agents can be configured in two ways when an agent is created in Claude Managed Agents through the beta endpoint `POST /v1/agents` (header value `managed-agents-2026-04-01`). One way is a coordinator with a roster of agents, and the other has separately switchable advisor, subagents and workflows members. Anthropic recommends the second, whose type is `multiagent_20261001`, over the first, whose type is `coordinator`. Both are values of `type` inside the optional `multiagent` parameter.

```json
{"multiagent": {"type": "multiagent_20261001", "subagents": {"type": "enabled"}}}
```